**How a Python MCP client picks between `server/discover` and the 2025-11-25 handshake**

On connecting to a Model Context Protocol (MCP) server, the Python MCP SDK's `Client` can first try `server/discover`, keeping the 2025-11-25 handshake as its fallback. A program gets this probe-then-fallback behavior without choosing a mode, since the SDK uses it by default. This describes the SDK as used in the client tutorial, which requires version 2.4.0 or higher. To request the behavior by name, pass the argument `mode="auto"` when constructing `Client`.